**If a Claude stream goes quiet halfway through, I assume the PHP SDK waits out the usual 10-minute timeout. Right?**

No, the 10-minute default is for non-streaming requests. In the Anthropic PHP SDK, a stream that has already started fails by default after 5 minutes with no data. That limit has its own request option, `streamIdleTimeout`, measured in seconds. You set it the same way as `timeout`, through `RequestOptions::with(...)` on the client or on a single request. For example, this client allows two minutes of silence:

```php
use Anthropic\RequestOptions;

$client = new Client(requestOptions: RequestOptions::with(streamIdleTimeout: 120));
```

For one request, pass the same `requestOptions` argument on the call instead.